**Our team tracks Claude Tag domain entries by their `apr_` IDs. To change what one matches, is delete-and-recreate the only route? We'd lose the ID.**

Update it in place instead, and the ID stays the same. A domain entry is the rule in a Claude Tag Bundle that allows or blocks Claude's network requests to the hosts it names, and an update changes which requests it matches. Two rules govern the result. Any field missing from your request retains its current value. Any list in your request overwrites the stored list entirely, so include every item you still want.

The Claude Tag API is in beta (header `experimental-claude-tag-2026-10-21`) and open only to Claude Enterprise organizations. Flipping an entry between allow and block takes more fields than a match-only update.